**Layering `append` over CLAUDE.md or an output style**

`append`, the field on the `claude_code` preset that adds your instructions to the Claude Code system prompt, can be combined with the file-based customization methods of the Claude Agent SDK. A persistent output style or CLAUDE.md file defines the long-lived behavior, and `append` places session-specific instructions on top of it. The saved configuration is left untouched, so the output style or CLAUDE.md file is the same after the session as before it.